**Same error type, different situations: what triggers `tool_use_limit_reached_error`?**

*Seen it twice on self-hosted Claude Managed Agents: once on an MCP-only agent, once on a big single task.*

Those match the error's two causes:

- **A long run of tool-calling replies.** The session's primary thread hit 500 replies in a row that called tools, with no answer between them from a client or a worker (the process that runs tools such as `bash`). An agent that calls only MCP tools can get there. The limit can't be changed.
- **Replies that ran out of room during a tool call.** Here the message begins with `This turn stopped because 5 model responses`. Ask for the work in smaller pieces.

Either way, a `user.message` continues the session. Set a session budget if your client sends it automatically.